Keeping strangers out of a tunnel is one problem, and keeping the carrier from reading what passes through is another. MCP tunnels on Claude Platform (research preview; MCP is Model Context Protocol) solve them with different TLS layers. Against unauthorized clients, Anthropic and the transport provider use mutual TLS plus IP validation, known as outer mTLS. Against inspection by the transport provider or any other network intermediary, encryption runs from Anthropic's back end all the way to the proxy in your network, and that layer is inner TLS.